**What happens to a server's tools when a refresh fails**

A failed attempt to re-query an MCP (Model Context Protocol) server's tool list in the TypeScript Agent SDK doesn't discard the tools already known. The earlier tool set stays in place, and that server's entry is marked with the status `error`. A server lacking a live connection can't be queried at all, which is reported as `not_connected`. A successful re-query whose list was applied shows up as `refreshed`. These per-server outcomes are the `status` values in the result of the `RefreshMcpTools` tool.